**Q: I'm filling in the settings file for the `cma-sandboxes` chart on GKE and I'm stuck on DNS. What goes in `gke.dns`?**

The value depends on how your cluster resolves names. For Claude Managed Agents sandboxes installed with the `cma-sandboxes` Helm chart, a cluster on Cloud DNS for GKE, which is the Autopilot default, sets:

```yaml
gke:
  dns: cloudDns
```

A Standard cluster on kube-dns that runs NodeLocal DNSCache sets:

```yaml
gke:
  dns: nodeLocalCache
```

If you never turned NodeLocal DNSCache on, check anyway: new Standard clusters on kube-dns run it by default from GKE 1.34.1-gke.3720000, so a cluster created at that version or later may need `gke.dns: nodeLocalCache` without your having chosen the cache.